**Keeping separate engagements apart**

A lawyer handling two acquisitions asks for an update and wants it drawn from, and saved with, the right one.

The deal-team-summary skill in the corporate-legal plugin (Anthropic's anthropics/claude-for-legal repository) checks `## Matter workspaces` in the practice-level CLAUDE.md. If `Enabled` is `✗`, the default for in-house users, it uses practice-level context and the matter machinery stays invisible.

If workspaces are enabled and no matter is active, Claude asks which matter the brief is for. The lawyer says `practice-level` or runs:

```
/corporate-legal:matter-workspace switch <slug>
```

Claude then loads the active matter's `matter.md` for matter-specific context and overrides, and writes outputs to:

```
~/.claude/plugins/config/claude-for-legal/corporate-legal/matters/<matter-slug>/
```

The skill instructs Claude never to read another matter's files unless `Cross-matter context` is `on`.